**`/clean_gone` doesn't find branches**

`/clean_gone` is the command in Anthropic's Commit Commands Plugin that deletes local branches marked as [gone], meaning that they have been deleted from the remote repository. Sometimes it finds no branches with that mark. The plugin's README advises updating remote tracking in that case:

```bash
git fetch --prune
```

The README adds a condition: a branch must be deleted from the remote before it shows as [gone]. A branch that still exists on the remote will not carry the mark.